**I run Claude Code with an allow rule for my cleanup commands and a PreToolUse hook that returns "allow". Surely that covers `rm -rf` on my working directory too?**

No, neither of them covers it. Claude Code calls an `rm` or `rmdir` command a critical-path removal when it recognizes the target as a critical path, meaning a protected directory such as your working directory, your home directory or the filesystem root. An allow rule can't approve that kind of command, and a `PreToolUse` hook returning `"allow"` can't approve it either. The restriction holds even in the permission modes that skip other prompts. How Claude Code then handles a removal it has recognized is decided by the permission mode the session is running in.